**One Rivet module works, another fails without an error**

Running several Zoom Rivet modules together can leave one healthy and another failing silently. Diagnosis starts with ports, since no two modules should use the same one. It continues with event subscriptions, each of which has to be aimed at the endpoint of the right module, and with environment variables, which may have ended up shared with the wrong module by accident. "Rivet Common Issues", the guide in the Zoom plugin's `rivet-sdk` skill, files this problem under "Multi-module runtime conflicts".